Six method names cover the take-over on the Claude API tool runner (beta), the move where your code sends the assistant message and the tool results itself:

- TypeScript: `runner.pushMessages`
- PHP: `$runner->pushMessages`
- Java: `runner.setNextParams`
- Ruby: `runner.feed_messages`
- Python: `runner.append_messages`
- C#: `runner.PushMessages`

The Python and C# methods do not keep the tool function from running. The TypeScript and PHP methods do so only with a `tool_result` for every call. Go's `AppendMessages` does not take over.